Retrieving every candidate page at the start can be avoided when Claude screens the results first. With the Claude API tools below, search surfaces candidate URLs, Claude judges them by their snippets, and full content is pulled for just the two or three that appear relevant.

```json
{
  "tools": [
    { "type": "web_search_20260209", "name": "web_search" },
    { "type": "web_fetch_20260209", "name": "web_fetch" }
  ]
}
```

This combination of `web_search_20260209` and `web_fetch_20260209` is named cite-then-fetch.